A commercial counsel at a ticketing company receives a revenue-share agreement with a venue operator and cannot say at a glance whether his company is the buyer or the seller. The answer decides which set of positions applies. The vendor-agreement-review skill, in the commercial-legal plugin of Anthropic's anthropics/claude-for-legal repository, tells Claude to determine the company's side before applying the playbook. If the counterparty is a vendor or supplier providing goods or services, the company is purchasing-side. If the counterparty is a customer buying the company's product or service, the company is sales-side. The skill calls this usually obvious. For unclear cases such as a reseller agreement, a partnership or a revenue share, Claude is to ask: "Which side is [company] on for this agreement — vendor or customer?"